A media sector analyst designed a whole Spotify report around a list of operating figures he assumed he could get. Midway through his session with Claude, one of the central figures proved unavailable, and the report's structure fell apart.

This is a common issue in financial analysis with Claude. Asking for data that doesn't exist, or that current integrations don't offer, can derail the work. The solution is to ask what is available for the specific company before designing anything:

```
What operational metrics does Daloopa have for Spotify?
```

Daloopa is the integration that focuses on SEC filings and fundamentals. The check matters because different companies report different metrics, and not all historical data may be available. With the answer in hand, the analyst builds his report on figures Claude can actually retrieve and adjusts his approach at the outset.